Using `output-300k-2026-03-24` from the Claude Java SDK means treating the Message Batch (a set of asynchronously processed Messages API requests) as a beta batch. The beta raises the `max_tokens` cap to 300,000 on supported models, a group that leaves out Claude Opus 5.6 and Claude Sonnet 5.6. The batch goes through the beta client path, and the beta name sits on the outer builder imported from the beta package.

```java
import com.anthropic.models.beta.messages.batches.BatchCreateParams;

client.beta().messages().batches().create(BatchCreateParams.builder()
    .addBeta("output-300k-2026-03-24")
    .addRequest(request) // a BatchCreateParams.Request on a supported model
    .build());
```